The `system` field in an Amazon Bedrock finetuning example holds a system message, and it is optional. That rule comes from the August 2024 Claude Cookbook tutorial on finetuning Claude 3 Haiku, which also says that no extraneous keys are allowed. A line of the JSONL training file (one JSON object per line) can therefore include `system` alongside `messages` or leave it out, but it cannot add keys of its own. This line, with `system` omitted, fits the format:

```json
{"messages": [{"role": "user", "content": "user message"}, {"role": "assistant", "content": "assistant response"}]}
```